The parsing reference of plugin-dev's plugin-settings skill has two bash patterns for settings that may be missing from the frontmatter of a `.claude/plugin-name.local.md` file. In "Field with Default", an empty value is replaced by a default. In "Optional Field", the value is used only if it is non-empty and is not the string `null`. `VALUE` and `OPTIONAL` each hold a field extracted earlier with `grep` and `sed`.

```bash
# Use default if empty
if [[ -z "$VALUE" ]]; then
  VALUE="default_value"
fi

# Only use if present
if [[ -n "$OPTIONAL" ]] && [[ "$OPTIONAL" != "null" ]]; then
  echo "Optional field: $OPTIONAL"
fi
```